Writing a test fixture for a bug tracker's token endpoint, an engineer needs a realistic success body. The tracker exposes tickets through an MCP server, and customers want their agents to read them under the agents' own identity.

Workload authorization grants in Claude Managed Agents, a beta available by request, cover that case. Anthropic posts a grant, a short-lived JWT that identifies the agent and its organization. If all checks pass, the authorization server answers with a body like this example:

```json
{
  "access_token": "eyJhbGciOiJSUzI1NiIs...",
  "token_type": "Bearer",
  "expires_in": 300,
  "scope": "tickets:read"
}
```

The token type is `Bearer`, and the example scope is `tickets:read`. The test should assert that `expires_in` is present and that no refresh token appears. It can also confirm that the token's audience is restricted to the request's `resource` value.